Tomás runs the booking system for a climbing gym. His MCP server passes along whatever the membership API returns, typed as `Promise<any>`, and a record with a missing email went straight through unnoticed.

The Node/TypeScript guide in Anthropic's mcp-builder skill (anthropics/skills repository), written for projects already on v1 of `@modelcontextprotocol/sdk`, labels that pattern bad because it gives no type safety. Its recommended pattern uses Zod, which provides runtime type validation. Tomás describes the data once as a schema, derives the TypeScript type from it with `z.infer`, and returns the result of `parse`, which checks the API response while the program runs.

```typescript
const UserSchema = z.object({
  id: z.string(),
  name: z.string(),
  email: z.string().email(),
  team: z.string().optional(),
  active: z.boolean()
});

type User = z.infer<typeof UserSchema>;

async function getUser(id: string): Promise<User> {
  const data = await apiCall(`/users/${id}`);
  return UserSchema.parse(data);  // Runtime validation
}
```